Web and desktop, every plan, beta, not yet mobile: those are the availability terms for the feature that lets Claude draw a diagram, chart or interactive tool in the middle of its answer. These are Claude's inline visuals. A person reaches them by chatting at claude.ai in a browser or in one of the Claude desktop apps. The access for all plans is tied to the beta period.